**Q: My understanding is that a request srt-proxy blocks doesn't even cause a DNS lookup. Is that so?**

Yes. srt-proxy, the standalone HTTP proxy of Anthropic's Sandbox Runtime (srt), dials nothing before a verdict. Each request it would forward goes first to the decider, a separate process that allows or denies it, and the proxy resolves and connects to the upstream only after an allow.

Four kinds of request therefore leave the host with no DNS query and no connection: those that are denied, those that are refused, those that time out and those that are malformed. Name resolution is a step that follows the allow and comes before dialling.